**Detecting an `owner/*` change on a Claude Tag Bundle**

Adding an `owner/*` entry to a Claude Tag Bundle's repositories, or removing one, doesn't produce a list of individual repositories whose write access changed. In the Activity Feed's `ccr_agent_proxy_profile_updated` event, the `github_access_changes` item for that GitHub organization names none as gained or lost. The feed expresses `owner/*` as the value `all`, so look for it in `access_mode` and `previous_access_mode` instead. Claude Tag's API is a beta feature restricted to Claude Enterprise.